Where does Anthropic say why a federated JWT was denied, given that the 401 reads only `Authentication failed`? The reason is written to the entry for that attempt in the Claude Console. If a workload's `sub` claim does not fit the rule's `subject_prefix`, the entry shows `match_subject_prefix`; if a rule covering several workspaces receives a request without a workspace, it shows `workspace_id_required`. These entries make up the Workload Identity Federation authentication history, found at `https://platform.claude.com/keys/workload-identity?tab=history`.